Tool use with the Claude Messages API keeps the executable part of a tool away from Claude. The function that runs a tool is never sent to Claude. What Claude sees is limited to two things: the tool definition that the developer sends and the results that the developer returns. For that reason the definition is the first place to look when Claude calls the wrong tool, makes several calls for one fact, or passes a badly formatted value, such as `0142` where the code wants `MEG-2026-0142`.